A systems integrator is preparing a setup checklist for a client whose factory uses Litmus Edge industrial devices. The client wants to work with those devices from Claude on a desktop computer. The integrator needs to know which pieces are involved, who hosts each one, and where the server software can be found.

Litmus MCP, listed among the plugins on the Claude marketplace, is an extension that acts as a bridge. On one side is Claude Desktop. On the other is a Litmus MCP Server, which the user runs on their own network. The extension connects the two, and through that server Claude gets access to the Litmus Edge deployment.

The checklist therefore has two parts: run the Litmus MCP Server on the client's network, and add the extension to Claude. For the server, the Litmus MCP listing points to https://github.com/litmusautomation/litmus-mcp-server.